**What to have ready before running Anthropic's sample email client**

An email account with IMAP access turned on, an Anthropic API key from console.anthropic.com, and the Bun runtime are what a developer gathers before starting. Node.js version 18 or later can take the place of Bun. Together these meet the requirements of the Email Agent Demo, the demonstration email client that Anthropic built on Claude and the Claude Code SDK for local development only.